`bearer`, `basic`, `gcp_service_account_key` and `oauth2_jwt_bearer` are the four `auth.type` values that the Claude Tag API can add to a Bundle. A credential of any other type, such as `aws_sigv4` or `oauth2_authorization_code`, is read-only: the API can read it but can't update or delete it. Having one of the four types isn't sufficient, though. A credential is also read-only if it holds a setting that the API lacks, for example a limit on HTTP methods, another port, or extra JWT claims. The API is in beta, for Claude Enterprise organizations only.